Suppose your policy team asks whether a tighter carve-out would work in place of exempting Anthropic's entire AWS account. The accurate reply has two parts: it should be enough, and Anthropic hasn't seen one pass. Where a resource control policy (RCP) exception was needed for customer-owned storage in the Enterprise Frontier Safeguards beta, Anthropic has seen **Test setup** in the Claude Console succeed with one kind alone, the account-wide exception for `804820989669`.